A header can be marked optional in an endpoint's parameter list and still be needed in practice. For tunnel certificate lookups in the Claude API, `anthropic-beta` is typed as an optional array of AnthropicBeta values, yet the research-preview Tunnels API requires it to carry `mcp-tunnels-2026-06-22`. The other two listed headers, `anthropic-version` and `anthropic-workspace-id`, are optional strings. This set of three belongs to the Get Tunnel Certificate endpoint, `GET /v1/tunnels/{tunnel_id}/certificates/{certificate_id}`, which can change with no deprecation period.